A print shop's preflight tool shrinks each label proof to a size the model accepts, then uses Claude's boxes as they come. The developer worries that a new upload path could skip the shrinking and misplace boxes without anyone noticing, and would prefer a loud failure.

The Claude Messages API offers that per image. Setting the optional `transformations` field on an image content block opts out of automatic resizing:

```json
{
  "type": "image",
  "source": { "type": "base64", "media_type": "image/png", "data": "..." },
  "transformations": { "oversized_image": "error" }
}
```

If the marked image is too large for a model named on the request, the API returns a 400 `invalid_request_error` naming its dimensions and the largest dimensions that fit. Rescale to that target and resend. Omitting the field means `"downsize"`. The `document` block for PDFs does not accept it, and a marked image whose dimensions cannot be determined is also rejected.